**How Claude Code points Claude to the right tool after a wrong name**

Suppose Claude calls `read` in lowercase. Tool names in Claude Code are case-sensitive, so the call fails, but the result tells Claude which name works: `Error: No such tool available: read. Tool names are case-sensitive: call Read instead.` A hint like this, stating the cause or the correct tool, is appended to the `No such tool available` error only in cases where Claude Code can work out why the tool is absent from the session's tool list.